An agency account manager has one developer for one afternoon and dozens of page-level problems on a client's hotel website. She has to decide which fixes cannot wait.

The on-page issues table in the `/seo-audit` skill, from Anthropic's marketing plugin in anthropics/knowledge-work-plugins, grades every problem Claude finds. Its columns are:

```
| Page | Issue | Severity | Recommended Fix |
```

Severity has four levels. Critical means the issue is directly hurting rankings or preventing indexation. High means a significant impact on SEO performance. Medium marks a best practice violation with moderate impact. Low is a minor optimization opportunity.

With the table in hand, the manager can send the developer the Critical rows first, each paired with its page and recommended fix, then work down through High, Medium and Low as time allows.